**Q: Does Anthropic's Small Business plugin apply the 600 contractor threshold to every business, whatever the country?**

No. The plugin's currency and locale rule says a legal threshold must name its law. The 1099-NEC 600 line is US federal law, so a skill that uses it has to say so and may apply it only when the stored `Country` field is US. In the rule's words, there is no generic "contractor threshold"; the number belongs to a regime.

Deadlines get the same treatment. "Due 15 September" is a US federal estimated-tax date, and the rule allows it to appear only on the US path, so a business in another country should not see it.